**Q: How does the prior auth skill in anthropics/healthcare check that a procedure code is real?**

A: In Step 2b of its Intake & Assessment subskill, the Prior Authorization Review skill tells Claude to validate each CPT/HCPCS procedure code with WebFetch against the CMS Physician Fee Schedule. The code goes into the `L` parameter of the search URL:

```python
for code in cpt_hcpcs_codes:
    result = WebFetch(
        url=f"https://www.cms.gov/medicare/physician-fee-schedule/search?Y=0&T=4&P=0&L={code}",
        prompt="Extract the following information: 1) Is this CPT/HCPCS code valid and currently active? 2) Short description of the procedure/service 3) Status (active/inactive/deprecated)"
    )
```

Claude extracts and stores three things per code: whether it is valid and currently active, a short description of the procedure or service, and its status, which is active, inactive or deprecated.